**`anthropic-beta: experimental-claude-tag-2026-10-21` and its companion headers**

`anthropic-beta: experimental-claude-tag-2026-10-21` has to be present on each call to the Claude Tag API, a beta for Claude Enterprise organizations. Leave it out and every request returns `404`, as though the endpoint didn't exist. With cURL the caller sets it by hand, next to the key and version headers:

```bash
-H "x-api-key: $ANTHROPIC_API_KEY" \
-H "anthropic-version: 2026-10-21" \
-H "anthropic-beta: experimental-claude-tag-2026-10-21"
```

Those three belong on every request. `content-type: application/json` is added when the request has a JSON body.